**Different people in our direct-provider Office agents rollout should send traces to different OpenTelemetry collectors. Can Entra ID handle that per user?**

Yes. For Microsoft Office deployments that authenticate against Amazon Bedrock, Google Vertex AI, or a gateway, register the collector keys as Azure Entra ID directory extension attributes. Then set them for each user with a Microsoft Graph PATCH against the user object.

The add-in reads the values from the user's ID token using Nested App Authentication (NAA). The claim `extn.otlp_endpoint` maps to `otlp_endpoint`, the collector's base URL, and `extn.otlp_headers` maps to `otlp_headers`, the optional authentication headers.

This channel requires `entra_sso=1` in the manifest URL parameters, which enables NAA token acquisition. Azure encodes directory extension values as single-element arrays in the ID token, and the add-in unwraps them automatically.